**`BrowserRefTarget`**

`BrowserRefTarget` is an object in the Claude Messages API that identifies an element on a web page by reference. It has `type: "ref"` and a string field `ref`, such as "ref_7", which a prior `read_page` or `find` result returned. Two limits apply. A reference is scoped to the tab that produced it, and it becomes stale after navigation or a major re-render.

```json
{
  "type": "ref",
  "ref": "ref_7"
}
```